Jordan asks Claude for a launch status in a Slack channel, and four minutes later Sam replies in the same thread: "fold in the vendor quotes from last week's thread too". Sam did not start the task and did not type `@Claude`, yet the instruction is absorbed into the work underway with no restart. An active session belongs to everyone in the thread, so any channel member can redirect it, supply context, or continue from the result. In Claude Tag this is steering by thread reply.